# How to see Claude's last response while writing a prompt in your editor (Claude Code)

Pressing `Ctrl+G` in Claude Code opens the prompt you are typing in your external editor. By default the editor buffer contains your prompt and nothing else, because the Boolean key `externalEditorContext` defaults to `false`. These steps add Claude's previous response to the buffer for reference.

**1. Turn the key on.** Run `/config` and enable **Show last response in external editor**, or edit `~/.claude.json`, the global config file:

```json
{
  "externalEditorContext": true
}
```

A `settings.json` file is the wrong place for this key, since Claude Code ignores it there.

**2. Press `Ctrl+G` at the prompt.** The buffer now begins with Claude's previous response, with each line written as a `#` comment:

```text
# ─── Claude's last response (for reference; removed on save) ───
# I added the retry loop to fetchUser in src/api.ts and a test
# for the timeout case. Want me to wire the same retry into
# fetchOrders?
# ─── Write your reply below this line ──────────────────────────

Yes, and cap it at three attempts.
```

**3. Type under the marker line.** The marker is the line that reads "Write your reply below this line". Only the text beneath it is sent as your prompt.

**4. Save.** Deleting the reference text by hand is unnecessary, because Claude Code strips those comment lines when you save. In the buffer above, Claude receives `Yes, and cap it at three attempts.` and none of the quoted response.

To return to a buffer with only your prompt, set `externalEditorContext` to `false`.